An auto-repair software vendor plans three Claude features: a one-shot rewriter for invoice notes, a shop assistant that mechanics keep open in a single chat for months, and an agent that chases a parts order through many tool calls. The engineering lead asks which ones risk running out of room.

The second and third are the cases threshold compaction is meant for. This beta feature of the Messages API extends the effective context length by summarizing older context automatically. It suits multi-turn chats where users should stay in one conversation for a long period, like the shop assistant. It also suits task-oriented prompts with heavy follow-up work, often tool use, that might exceed the context window, like the parts agent. The short rewriter matches neither pattern.

Both long-running features enable it with a `compact_20260112` edit in `context_management.edits` and the beta header `compact-2026-01-12`.